**Q: New to MCP here. A user closes my app halfway through filling a cart and reopens the chat on their phone. Do I need to build something so the model finds the cart again?**

With explicit state handles, as described in SEP-2567 (created 2026-03-11) for the Model Context Protocol, no additional resumption machinery is needed as long as the client persists its chats, which most clients do. A handle is an identifier such as the `basket_id` that `create_basket()` returns. It appears in a tool result, so it is part of the chat transcript and is saved along with it. Reopening the conversation after an app restart, after a page reload, or on a different device puts the handle back in front of the model. The server's own durability policy still applies, so a basket may have expired in the meantime.